**The crop origin offset in Claude coordinate work**

The crop origin is the position, in the full image, of a crop's top-left corner. When a developer cuts out a region of interest and sends only that crop to Claude, the returned coordinates must be offset by this origin to refer to the full image again. With a crop starting at `(600, 400)` that Claude does not resize, a returned point `(50, 30)` becomes `(650, 430)`. Cropping helps because small elements lose precision when Claude downscales an image. A high-resolution-tier model is the other option for fine targets.